**Is there something built in for translating MCP objects into Claude requests?**

I'm new to Model Context Protocol (MCP) and have been mapping an MCP server's tools and prompts into Claude's request format by hand. Does the Anthropic TypeScript SDK do that for me?

**Answer:** Yes. The SDK includes four beta MCP helpers that convert MCP types into Claude API types, which cuts the boilerplate around tools, prompts and resources:

```typescript
import {
  mcpTools,
  mcpMessages,
  mcpResourceToContent,
  mcpResourceToFile
} from "@anthropic-ai/sdk/helpers/beta/mcp";
```

`mcpTools` prepares a server's tools for `anthropic.beta.messages.toolRunner()`. `mcpMessages` converts the messages of an MCP prompt. `mcpResourceToContent` makes a resource usable in a message's `content` array, and `mcpResourceToFile` prepares one for `anthropic.files.upload()`.